Each Claude message thread (a beta, server-stored Messages API conversation, header `message-threads-2026-08-12`) is tied to a single model. When server-side fallback produces a response from another model, the API leaves that response out of the thread. The conversation proceeds through a fresh create request that holds everything so far, the fallback response and the next message, and that still sends the server-side fallback beta header. The SDK's thread helper does this automatically. Custom code detects the case by looking in `usage.iterations` for a `fallback_message` entry.